**Why a bootstrap-delivered Bedrock base URL is dropped**

Claude Desktop on 3P, the third-party inference setup of Claude Desktop, discards a Bedrock base URL from a bootstrap server when the URL's origin differs from the origin of `bootstrapUrl`. There are two ways around this. With `bootstrapOidc` set, the restriction is lifted. Values placed in an MDM profile, the local configuration file or the Enterprise Admin Console are never subject to it. The behavior is called origin pinning, and `inferenceBedrockBaseUrl` is a key labeled origin-pinned.